When a user types "What is quantum computing?" into a chat app and sees a reply seconds later, the message has crossed several systems. In an app that runs Claude on Google Cloud's Vertex AI, the client contacts the developer's server, the server calls Vertex AI, Claude processes the input, Vertex AI answers the server, and the server answers the client. These five stages are called Request to Server, Request to Vertex, Model Processing, Response to Server, and Response to Client. Together they form the request lifecycle, which is useful knowledge for system design and troubleshooting.